**`REG_MULTI_SZ` seems like the natural fit for a list, and I usually use `REG_EXPAND_SZ` for paths. Are those fine for Claude Desktop policy on Windows?**

Neither is. Claude Desktop on third-party (3P) doesn't read `REG_MULTI_SZ`, `REG_QWORD`, or `REG_BINARY` values, and a configuration key written as one of those types counts as unset.

`REG_EXPAND_SZ` causes a different problem. The app can't read the value, yet a value of that type makes it treat machine policy as present. That matters because the app ignores `HKCU\SOFTWARE\Policies\Claude` entirely when machine policy is present under `HKLM\SOFTWARE\Policies\Claude`.

Write values as `REG_SZ`, with lists as JSON text such as `["claude-sonnet-5","claude-opus-5"]`. `REG_DWORD` is also accepted for boolean and integer keys.